**Can I write `"amount": "1.25"` or `"amount": 1.25` for a dollar-and-a-quarter budget on a Claude Managed Agents session?**

Neither form matches the format; write `"125"`. In a Claude Managed Agents (beta) session budget, `max_list_cost.amount` is a whole number of US cents, so multiply the dollar figure by 100. That gives `"125"` for $1.25 and `"500"` for $5. Keep the quotes as well: the API takes a string instead of a number so that floating-point rounding is never applied to the cap. A $5 limit looks like this:

```json
{"type": "limit", "max_list_cost": {"amount": "500", "currency": "USD"}}
```